A plugin's marketplace entry, its object inside the `plugins` array of `.claude-plugin/marketplace.json`, can declare Claude Code plugin dependencies through a `dependencies` array. This is a second place for them besides the plugin's own `plugin.json`. The entry below makes `deploy-kit` depend on `audit-logger` from another marketplace, which `allowCrossMarketplaceDependenciesOn` must permit unless the dependency is already enabled at the same scope:

```json
{
  "name": "deploy-kit",
  "source": "./deploy-kit",
  "dependencies": [
    { "name": "audit-logger", "marketplace": "your-shared-marketplace" }
  ]
}
```